After an app update, a network engineer at an insurance broker gets reports that turns in the Claude tab of Claude Desktop are failing. The company sends its Amazon Bedrock Mantle traffic through its own proxy, which rejects requests that it doesn't recognize.

The proxy is the place to look. In Claude Desktop 19.39161.1 or later on 3P, a Claude tab session in **Manual** mode asks the inference provider to review Claude's shell commands and the sub-agents that Claude starts. If the proxy refuses requests that ask for this review, turns in the Claude tab can fail.

The remedy is to have the proxy pass each request through unchanged. Disabling the review isn't an option: no Claude Desktop setting turns it off, and it applies even where `autoModeEnabled` is `false`.